A reorganization at a robotics firm dissolved two teams. Yuki needs an overview of the group-level Claude Code settings, and she wants to clear those of the dissolved teams from her Rust maintenance tool.

The Anthropic Rust SDK keeps Claude Code managed settings for RBAC (role-based access control) groups in the beta resource `client.beta().organization().claude_code().managed_settings().rbac_groups()`.

For the overview, `list(RbacGroupListParams)` calls `GET /v1/organizations/claude_code/managed_settings/rbac_groups`. It returns `Page<BetaClaudeCodeRbacGroupManagedSettingsSummary>`. These entries are summaries, a different type from the `BetaClaudeCodeRbacGroupManagedSettings` that `retrieve` returns for one group.

For the cleanup, Yuki calls `delete(RbacGroupDeleteParams)` once per dissolved team. It sends `DELETE /v1/organizations/claude_code/managed_settings/rbac_groups/{rbac_group_id}` and returns `BetaDeletedClaudeCodeRbacGroupManagedSettings`.